`mcp_servers`, `system` and `inference_geo` are spelled differently across the SDKs for Claude Managed Agents (beta) session overrides, the fields sent in an `agent_with_overrides` object. For `mcp_servers`, Java and PHP use `mcpServers`, C# uses `McpServers`, and Go uses `MCPServers`. For `system`, Ruby uses `system_`, while C# and Go use `System`. For `inference_geo`, which sits inside the `model` override, Java and PHP use `inferenceGeo`, and C# and Go use `InferenceGeo`.